**Creating a Bundle Domain in a full Bundle (Claude Tag API, beta)**

A Bundle in Claude Tag has room for a limited number of Bundle Domains. If it is already at that maximum, a create request to the beta Claude Tag organization API fails with status 400. Requests of other kinds never produce this particular error, so code that handles it belongs on the create path. The error code that names the condition is `domain_limit_exceeded`.

```
error_code: "domain_limit_exceeded"
```